**Attachments that Claude's file tools can't reach on a Windows SSH host**

When a user attaches a file to a Claude Desktop SSH remote session on a Windows host and Claude's file tools can't reach it, one managed setting can explain it. The same setting puts the session's plugin files out of reach on that host. On hosts that don't run Windows, attached files remain readable with the setting in place. The key is `blockReadsOutsideWorkingDirectories`.